Election night will bring a rush of readers to a local newspaper's results explainer, which Claude writes. The editor asks the developer two things: who controls the ceiling on request volume, and through which channel the extra usage gets billed.

Both answers follow from the Google Cloud offering in use.

With Claude Models on Google Cloud (Anthropic managed), Anthropic manages the rate limits, and billing runs through Google Cloud Marketplace. With Claude Models on Google Cloud (Google managed), Google Cloud manages the rate limits and bills the traffic as Agent Platform usage.

Either way, the charges appear on the newspaper's Google Cloud bill, so simply being billed there does not identify the offering. The SDK client name does: `GoogleCloud` in the name means Anthropic managed, and `Vertex` means Google managed (both are lowercase in Go).